**`bedrock-runtime` and mid-conversation system messages: any catch?**

One catch: on Amazon Bedrock's `bedrock-runtime`, the feature is available through InvokeModel only. Converse doesn't support it, so an application that appends `role: "system"` messages partway through a Claude conversation has to send those requests with InvokeModel.

Within that limit the feature is stable on `bedrock-runtime`. It's also stable on the Claude API, Amazon Bedrock, Claude Platform on AWS, Microsoft Foundry and Claude Models on Google Cloud, in both the Anthropic managed and Google managed forms. You still need a supported model, such as `claude-opus-5-6` or `claude-sonnet-5-6`. Adding and removing tools mid-conversation is a separate capability that remains in beta.